**Q: My `Edit|Write` hook blocks edits to `.env` in Claude Code, so the file is locked down now, correct?**

Not yet. A `PreToolUse` hook matching `Edit|Write` stops those two tools, but Claude can still change the file with shell commands. Two further layers narrow the gap.

The first is an `Edit` deny rule for each path, listed under `permissions.deny` in `.claude/settings.json`. For the `.env` in the project root, the rule is `Edit(/.env)`. Such rules block some of the shell commands, not all, and Claude can still change `.env` in other ways.

The second is the sandbox. Configure it to limit which files commands can write to.